**Q: Our build servers already have the whole toolchain installed. Could a Claude Managed Agents agent run its bash commands there, and what would I have to operate?**

Yes, with a self-hosted sandbox, which moves tool execution into your own infrastructure or VPC. Ordinarily Managed Agents (beta) provisions a container per session for bash commands, file operations and code. The self-hosted option uses this configuration:

```
config: {type: "self_hosted"}
```

What you operate is a worker. It uses the `ANTHROPIC_ENVIRONMENT_KEY`, and you can run it from the SDK with `EnvironmentWorker.run()` or from the `ant` CLI:

```
ant beta:worker poll
```

The piece you're hosting is tool execution. The agent loop itself runs on Anthropic's orchestration layer.